**Q: My MCP App mockup has a little "ask a question" text box at the bottom and a scrollable results area inside the card. Good to ship in Claude?**

Both elements are on the list of patterns to avoid in Anthropic's design guidelines for MCP Apps, the interactive interfaces that appear in Claude's conversational flow. The text box is a chat input, and an MCP App shouldn't include chat inputs or conversational UI that replicate Claude's own features. The scrollable area is nested scrolling, which you should drop because an inline card, the compact component embedded directly in the conversation, is meant to auto-fit its height to its content. Remove the chat box, and let the card size itself to what it shows.